**Scoping a `/claude-api hillclimb` run to lower cost per request. I listed the system prompt and tool descriptions as editable. Missing anything?**

Probably the largest levers. For a cost or latency goal on a Claude app, the biggest movers are usually the choice of model and the API parameters, such as `effort`, `max_tokens` and caching. Your scope says nothing about them either way.

Go through each one and mark it explicitly in or out: whether the model may change, whether `effort` may change, whether `max_tokens` may change, and whether caching may change. Ruling one out is allowed, and anything you declare off-limits is treated as a hard constraint. What matters is that the decision is stated before the rounds begin.